On his first day as an IT administrator, Kofi is asked to get a colleague's copy of an email search sample running. The colleague is on leave and left only a sticky note with the repository name, so Kofi has been guessing at which settings the project needs.

The project is the email-agent demo in anthropics/claude-agent-sdk-demos, and version 1.0.0, dated 2025-08-01, shipped with three kinds of documentation. A README gave setup and usage instructions, which is where Kofi should begin. Environment configuration examples showed how the project's environment could be configured, replacing his guesswork about settings. API documentation covered `EmailSearcher`, the demo's TypeScript class, which becomes useful once he or a developer needs to call it from code.